A smoke test for an aquarium-supply shop's product advisor fails whenever the activity query comes back with no items. The developer wrote it that way, reasoning that an empty response means the feed was never enabled. The shop uses Claude Platform on AWS.

The test's logic is wrong. When `GET /v1/compliance/activities`, the Activity Feed request, returns a list, the Compliance API is on, and that holds even if the list is empty. The test should pass on any list. A disabled Compliance API produces a 400 error instead: `Compliance API is not enabled for this organization`.

The test also shouldn't expect a recent entry right away. An Access Transparency event, named `anthropic_access` and recording that someone at Anthropic viewed your data, can take up to 2 business days to appear in the list.